Zingage gave Claude full autonomy early on, and co-founder and CEO Victor Hunt said it "shipped plausible code fast" but "drifted from our architecture in ways that looked right but weren't." The team responded by writing down every invariant: how they frame problems, what has to be true no matter what, and how to prove something works instead of trusting a confident answer. Hunt, quoted in Anthropic's "The Claude Code guide for startups" (August 20, 2026), called the result "567 lines of how this team thinks."